Tobias leads a team that runs multi-step automated jobs in Claude Code. He wants one step's agent to receive extra instructions and run on a different model, and he doesn't want to block that agent to achieve it.

Until Claude Code 2.1.300, blocking was his only option in a mod, an add-on that reacts to Claude Code events through hooks. The `agent.spawn` mod hook could only refuse workflow agents, the agents that a workflow starts. Version 2.1.300 added support for rewriting a workflow agent's `prompt` and `model` in that same hook.

Tobias's mod can now use `agent.spawn` to change the workflow agent's `prompt` so that it carries his added instructions, and to change its `model` to the one he prefers for that step.